**How much time should I budget for the MIT to Apache 2.0 switch?**

*I'm estimating our move to Claude API version `2026-10-21` and have a ticket called "handle SDK relicensing." What engineering work belongs in it?*

None in your application code. The Claude API SDKs and the `ant` CLI change from the MIT License to the Apache License, Version 2.0 with their first releases for `2026-10-21`, and that change alone doesn't require you to edit any source.

One follow-up may apply. If your team records the licenses of its dependencies, update the entries for these packages to Apache 2.0 when you upgrade them. A team that keeps no such record has nothing to do. The same upgrade does bring other changes that need code edits, such as removed methods and constants, but those are separate from the license.